**Letting developers reach their repositories from the desktop app**

Sofia leads a mobile team whose developers copy pull request text into Claude Desktop on 3P (third-party) by hand. She asks IT for a direct connection.

The app bundles a GitHub connector. An entry in the `managedMcpServers` configuration key with `server` set to `github` turns it on, and the in-app configuration window calls it **GitHub**.

```json
{
  "name": "github",
  "server": "github",
  "clientId": "<oauth-app-client-id>"
}
```

The `clientId` field is optional. When set, it is a GitHub OAuth app client ID, and device flow must be enabled on that app. When it is blank, people connect with their GitHub CLI sign-in, after first running `gh auth login`. Claude then gets all of that sign-in's access, within `toolsets`, `readOnly` and `toolPolicy`. Older versions drop an entry without `clientId`, so IT should update devices before leaving it blank.